Two bug reports land on Olga's desk from testers of a music-lesson app that uses Zoom's prebuilt video interface. One says the call screen looks half broken. The other says leftovers from the previous call linger after leaving.

Both match step 4, Confirm CSS and Lifecycle, of the UI Toolkit runbook in the partner-built Zoom plugin (anthropics/knowledge-work-plugins). The runbook says to ensure the toolkit CSS is loaded, and its decision tree lists missing CSS as one cause of a partially broken UI. It also says to call `closeSession`/`destroy` on teardown, with the stated aim of avoiding stale UI state. Olga should confirm that the Zoom UI Toolkit stylesheet reaches the page, then check that the code running when a session ends makes those teardown calls.